**Decision guide: choosing a deal command in Claude for Financial Services**

Anthropic's Claude for Financial Services repository groups skills into vertical plugins, and many skills have a slash command. This guide matches a task on a transaction to a command in the financial-analysis, investment-banking or private-equity plugin.

**If the task is a valuation or a model, start with financial-analysis.** Trading multiples of comparable companies call for `/comps` (comps-analysis). A discounted cash flow (DCF) valuation with weighted average cost of capital (WACC) and sensitivity analysis calls for `/dcf` (dcf-model). For a leveraged buyout model, run `/lbo` (lbo-model), and to fill in a 3-statement financial model template, run `/3-statement-model` (3-statement-model).

**If the task is executing a deal, turn to investment-banking.** Accretion/dilution M&A analysis lives here as merger-model (`/merger-model`). Mapping strategic and financial buyers is the work of buyer-list (`/buyer-list`). Bid instructions and process correspondence go to process-letter (`/process-letter`), and live deals with their milestones and action items go to deal-tracker (`/deal-tracker`).

**If the task is finding or vetting an investment, use private-equity.** Choose `/source` (deal-sourcing) to discover companies, check the CRM and draft outreach to founders. When a teaser or Confidential Information Memorandum arrives, `/screen-deal` (deal-screening) gives a quick pass/fail. Diligence checklists by workstream come from `/dd-checklist` (dd-checklist), and preparation for management presentations and expert calls comes from `/dd-prep` (dd-meeting-prep).

Whichever command is chosen, the user is responsible for verifying the output, and none of it is investment advice.